Month-end close calls for journal entries whose debits, credits and supporting documentation are all in order. That work covers accruals, amortizing prepaid expenses, depreciating fixed assets, booking payroll, recognizing revenue and any other entry made manually. Anthropic's Finance & Accounting plugin, published in the GitHub repository anthropics/knowledge-work-plugins, addresses it with a skill named `journal-entry-prep`. Two lines from the skill file's front matter give its name and its invocation setting:

```yaml
name: journal-entry-prep
user-invocable: false
```